Ingrid has built a content filter in the Amazon Bedrock console, published version 1, and now can't see how to make Claude Code use it. Her three-person consultancy connects to Bedrock directly, with no Claude apps gateway in between.

In that setup, an Amazon Bedrock Guardrail is applied through two request headers, one naming the Guardrail and one naming its version. She adds them to `ANTHROPIC_CUSTOM_HEADERS` in the `env` block of her Claude Code settings file, separated by `\n`:

```json
{
  "env": {
    "ANTHROPIC_CUSTOM_HEADERS": "X-Amzn-Bedrock-GuardrailIdentifier: your-guardrail-id\nX-Amzn-Bedrock-GuardrailVersion: 1"
  }
}
```

Ingrid replaces `your-guardrail-id` with her Guardrail's identifier. If she uses cross-region inference profiles, the Guardrail needs Cross-Region inference enabled. Organizations that use a Claude apps gateway apply the Guardrail by following the gateway's own procedure.